The Claude Startups page, where Anthropic presents its program for early-stage founders, features three Claude products for startups. The Claude API lets a company add Claude models with a single integration. With Claude Code, a developer describes what is needed, and Claude Code works across the code to build, debug, and ship it. Claude Managed Agents, the third product, is for creating production agents.